Who renews the certificate? A ferry operator's two developers disagree: one insists the cluster software that lets Claude read sailing timetables handles it, and the other has been reissuing it by hand. Either can be right.

They run an MCP tunnel on Claude Platform (research preview), installed on Kubernetes with the Anthropic Helm chart, and renewal of its server certificate follows the provisioning mode. With programmatic access, where the chart's setup component authenticates through Workload Identity Federation, the chart deploys a CronJob that renews the certificate automatically. With manual provisioning (`setup.enabled: false`), there is no CronJob, and someone must sign a new certificate with the existing CA.

Checking `setup.enabled` in `values.yaml` settles their argument. In either mode, the team still owns two jobs: watching the expiry date and confirming that each renewal finished.